**Q: For my Win32 Zoom Video SDK app I only care about joining a session and people turning cameras on and off. I figure I can write those two callbacks and skip the others?**

You can't skip them. The Zoom plugin's UI Integration Guide for Zoom Video SDK Windows (anthropics/knowledge-work-plugins) says to implement all 80+ callbacks in the delegate, the class deriving from `IZoomVideoSDKDelegate` that receives SDK callbacks. The two you want, `onSessionJoin()` and `onUserVideoStatusChanged`, are among them:

```cpp
class CustomZoomDelegate : public IZoomVideoSDKDelegate {
private:
    ZoomSDKManager* m_pManager;
    
public:
    void onSessionJoin() override {
        m_pManager->OnSessionStatusChanged(SessionStatus::InSession, "Joined");
    }
    
    void onUserVideoStatusChanged(IZoomVideoSDKVideoHelper* helper,
                                  IVideoSDKVector<IZoomVideoSDKUser*>* userList) override {
        // Handle video status changes
    }
    
    // ... implement all 80+ callbacks
};
```

Here `ZoomSDKManager` is the app's own class that holds the SDK object, and the delegate passes the join event on to it.